CMEK eligibility on Claude Platform depends on how a workspace is configured. A customer-managed encryption key (CMEK) can be attached when the workspace uses Standard data retention, which keeps data for 30 days, or when it uses Enterprise Frontier Safeguards (EFS), which is in beta. No other configuration qualifies, including legacy zero data retention (Legacy ZDR). After the key is attached, data retention for that workspace can't be turned off.